After fetching one page of an RBAC Group's members from the Claude API, a client needs to know whether further results remain in the page direction it requested. The response answers with a true-or-false field: true when there are more, false when there are none. That field is `has_more`, returned by List RBAC Group Members at `GET /v1/organizations/rbac_groups/{rbac_group_id}/members`, an endpoint that only Claude Enterprise organizations can call.